**How a Claude video agent confirms where dialogue falls**

To confirm that dialogue lands in the right places in a generated video, a Claude agent can work from caption files that carry timestamps. The developer requests them in the system prompt with an instruction such as:

```
Use the bash tool to run whisper.cpp and generate caption files with timestamps to verify dialogue placement
```

The captions come from whisper.cpp, which Claude runs through the bash tool.